Chats and sessions is the setting on a tag that controls whether Claude Enterprise users can tag chats and sessions. This kind of tagging, announced in beta on December 11, 2026, is off by default. It stays off until an Owner goes to Organization settings > Organization > Tags, opens a tag, and sets Chats and sessions to Optional.